**Checking my assumption before I ship: in Zoom Meeting SDK Client View, debug logging is off by default, but users still see a dialog when a join fails. Correct?**

Correct on both counts. Among the advanced boolean options of `ZoomMtg.init()` in the Zoom Meeting SDK Web Client View, `debug`, which enables debug logging, defaults to `false`, and `isShowJoiningErrorDialog`, which shows an error dialog on join failure, defaults to `true`. That dialog option is the only one in the group that starts on. The remaining three default to `false`, like `debug`: `patchJsMedia` applies media fixes automatically, `disableCORP` disables web isolation, and `leaveOnPageUnload` cleans up automatically when the page closes.